Claude Desktop, Claude Code, Cursor, Hermes Agent and Perseus are all MCP (Model Context Protocol) hosts named as compatible with one persistent-memory plugin for Claude. That list is not exhaustive, since the plugin's listing on claude.com claims support for any MCP host. The plugin making this compatibility claim is Perseus Vault.